**`127.0.0.1:8400`**

`127.0.0.1:8400` is the default address of a self-hosted Claude Managed Agents server started with Docker Compose. The stack publishes port 8400 only on `127.0.0.1`, the Docker host's loopback address, and what it serves there is plain HTTP, so its URLs begin with `http://`:

```bash
curl -s http://127.0.0.1:8400/cma-server/readyz
```

One exception applies. With some Docker Engine releases before 28.3.3, machines on the host's local network can also reach the port. The stack is for development, not production.